Before writing out yet another long block of instructions for Claude by hand, Priya, a freelance grant writer, wants to check whether something ready-made already covers her task and, if it does, add it to her own setup.

The Skills directory in Claude is the place to look. It is the skills part of Claude's unified directory, which also covers connectors and plugins. Priya goes to Customize > Skills, clicks the "+" button, and chooses "Browse skills." When she finds a skill that suits her work, she clicks the "Add" button on it, which adds the skill to her skills list.

The installed skill then appears in Customize > Skills and is enabled by default. It is view-only, so Priya can use it but can't edit its contents.